The sf-experience-cloud skill ships with the Cirra AI Salesforce Admin plugin, and the plugin's Claude marketplace listing labels it a "Salesforce Experience Cloud site expert." It is intended for users who want to list or inspect Experience Cloud sites, a category that the listing illustrates with communities, portals and help centers. It also shows which Experience Builder templates are available.